# Decision guide: which file to open when forking the Long-Horizon Coding Agent Demo

`LEARNINGS.md` in Anthropic's archived repository `anthropics/riv2025-long-horizon-coding-agent-demo` ties several deployment problems to particular files and settings. The situations below point to each one.

**If container logs are missing from CloudWatch, open the `Dockerfile`.** One possible cause is an entrypoint that does not wrap Python with `opentelemetry-instrument`, in which case OpenTelemetry (OTEL) logging auto-instrumentation never activates. Check whether `CMD` or `ENTRYPOINT` contains that wrapper.

**For the same symptom, look at the runtime environment variables.** Log export may depend on `OTEL_LOGS_EXPORTER=otlp`, which is unset by default, so add it and retest.

**Also look at how the Python code writes output.** OTEL auto-instrumentation patches the `logging` module but not `print`, so test whether `logger.info()` versus `print()` matters. A third possibility remains: the ADOT sidecar, which forwards telemetry, may pass along only traces and metrics and skip Python logs. `LEARNINGS.md` presents all three causes as possibilities and confirms none.

**If the question is where `PROJECT_ROOT` gets set, open `bedrock_entrypoint.py`.** The variable was missing from the subprocess environment, and this fix was applied there:

```python
env['PROJECT_ROOT'] = '/app'
```

The root fix still needed, per the document, is for `claude_code.py` to do this by default.

**Before running `make reset`, open the Makefile.** Its `GITHUB_REPO ?=` default names the original deployment's repository, and `make reset` closes issues and deletes branches in whichever repo that variable names. Left unchanged on another deployment, it would affect the wrong one. The recommended choices are to remove the default and force an explicit override, or to auto-detect it with `gh repo view --json nameWithOwner -q .nameWithOwner`.